Five test questions broke when a gardening-advice chatbot on the Claude API was set to think less. The developer read each transcript, judged all five unimportant and prepared to approve the cheaper setting. A rerun passed those five and broke several different ones.

The setting she lowered is Claude's effort, and this pattern is what an eval-driven cost search expects: lowered effort does not fail a fixed list of cases, and the failures move between runs. Inspecting individual cases therefore says little about whether the cut is safe. The decision needs aggregate non-inferiority over multiple runs, meaning that the overall eval score at lower effort is no worse than the current configuration's score across repeated runs. She runs the full eval several times at the lower effort, compares aggregates, and re-checks that `cache_read_input_tokens` is still nonzero so that the cost figures are trustworthy.